**Making elapsed time count for a team of agents**

When a lead agent and its helpers should care about how long their work takes, they can be given a shared wall-clock plus a signal that time counts. That signal takes one of two forms. One is a sentence saying that time matters, and the other is a latency budget on the clock line. Starter code for this lead-and-helpers design, with both options, appeared in the Claude Cookbook in September 2026 under the title "Multi-agent teams under latency pressure and budgets."